Only one mod shows when two of them draw in the band above the Claude Code prompt, because mods share that space. This affects Replay Theater, the edit-replay mod in anthropics/claude-code-playground, which puts its Replay hint and button there after a turn with file edits. Running it beside another mod that draws in the band means one of the two displays does not appear.